**Canopy build plan: drag-and-drop feedback**

Canopy's build plan, `prompts/canopy/BUILD_PLAN.md` in Anthropic's archived `riv2025-long-horizon-coding-agent-demo` repository, sets out drag-and-drop feedback for the JIRA-like app stage by stage. At pick-up, the item scales to 1.02 with increased shadow and a slight rotation (100ms). While being dragged, it has a reduced opacity of 0.9. A drop target shows a border highlight and a background tint. On drop, the item scales back and snaps into position (200ms spring). An invalid drop triggers a shake animation lasting 300ms.